A Code session that Claude Desktop on 3P runs over SSH on a Linux or macOS host finds its Google Cloud credentials on that host. With no credentials path configured, it takes the file left there by `gcloud auth application-default login`. With a path configured, it uses the file at the matching location under the user's home folder on the host, and a launcher is required when the local file sits outside the local home folder. For Google Cloud's Agent Platform, that path is the value of `inferenceVertexCredentialsFile`.